A customer support chatbot vendor is adding a handler that will track bans and restrictions on its user profiles. The developer assumes that registering a URL will replay everything that happened earlier, so the tracking table starts empty.

Organization webhooks, in beta on the Claude API, don't cover earlier actions. No `user_profile.enforcement_action_opened` event arrives for an enforcement action that opened before Anthropic turned on event delivery for the organization, or before the endpoint was registered. Delivery of user profile events also isn't live, so Anthropic doesn't send them.

Those actions still appear on the profile. To fill the table, list user profiles with both filter values:

```
enforcement_status[]=restricted
enforcement_status[]=banned
```

Keep requesting pages until `next_page` is `null`. The filter returns a `400` if the `anthropic-beta` header has `user-profiles-2026-09-04` or an earlier user profiles beta.